A developer building an internal dashboard for a game studio wants to sort roles into those Anthropic supplied and those the studio's administrators control. His first draft says that anything outside the first group belongs in the second.

That shortcut is unsafe with the `anthropic_rbac_roles` data source in the Anthropic Terraform provider, which is in public beta. Each RBAC (role-based access control) Role in its `items` list has a `source` attribute that says whether the role is built-in or custom, through two nested attributes named `built_in` and `custom`.

The documentation adds a warning: "More values of `type` may be added, so do not treat every role that is not `built_in` as `custom`." His dashboard should check for `built_in` and for `custom` separately, and leave room for a role that matches neither, so that a future kind of role is not mislabeled.